Verifying the scheduled queue is the step that follows staging all posts in the HubSpot staging reference of the canva-creator skill, from Anthropic's small-business plugin. Claude is told to call:

```
GET /marketing/v3/social/posts?status=SCHEDULED&campaignId=<campaign_id>
```

It shows the results in a table with date, channel, the first 60 characters of the caption, and status. Claude also provides the direct HubSpot campaign URL, `https://app.hubspot.com/content/{portalId}/social/campaigns/{campaign_id}`.